The origin of an Access Transparency transparency log is the fixed string that identifies the log. On Claude Platform, where the feature is in beta, each organization with Access Transparency has one log of its Access Transparency events, and the origin has this form:

```
axt.anthropic.com/<your organization UUID>
```

The origin never changes for the life of the organization.